**Counting affected people to locate a OneLogin mismatch**

The number of people who can't reach their Claude seats tells an admin where to look. One or two cases usually mean something in those particular OneLogin accounts, and opening Users → [Affected User] → User Info is the next step. A shared email format mismatch across most or all provisioned people points elsewhere: the problem is systemic, and the correction belongs in the identity provider's SCIM attribute mapping. This triage is relevant to Claude Enterprise plans and Console organizations that provision with SCIM.